`max_uses` enforces a cap on the number of web searches in a turn when set on Claude's web search tool in the Messages API. It does a different job from the system prompt, which can encourage a model such as Claude Opus 5.6 to search more readily or to prefer answering directly, but only steers. This entry limits a turn to five searches:

```json
{
  "type": "web_search_20250305",
  "name": "web_search",
  "max_uses": 5
}
```

Claude Managed Agents offers web search without `max_uses`.